A volunteer who maintains a neighborhood association's site edits plain HTML files and has no npm setup. She wants residents to join the monthly Zoom meeting from a page on the site using script tags alone.

Client View, the full-page interface of the Zoom Meeting SDK for Web, can be loaded from Zoom's CDN. The Client View skill in the partner-built Zoom plugin (anthropics/knowledge-work-plugins) lists five vendor scripts from `lib/vendor/`, namely React, React DOM, Redux, Redux Thunk and Lodash, with the meeting script last:

```html
<script src="https://source.zoom.us/{VERSION}/lib/vendor/react.min.js"></script>
<script src="https://source.zoom.us/{VERSION}/lib/vendor/react-dom.min.js"></script>
<script src="https://source.zoom.us/{VERSION}/lib/vendor/redux.min.js"></script>
<script src="https://source.zoom.us/{VERSION}/lib/vendor/redux-thunk.min.js"></script>
<script src="https://source.zoom.us/{VERSION}/lib/vendor/lodash.min.js"></script>
<script src="https://source.zoom.us/zoom-meeting-{VERSION}.min.js"></script>
```

`{VERSION}` is a placeholder that she replaces with the SDK version in every URL.